Creating and deploying a new Internet Computer (ICP) app can happen inside a conversation with Claude, as can finding ICP apps and their services, reading their data through queries, and making updates that are authorized. Financial transactions are not supported, and apps that already exist have to turn on agent access explicitly. These capabilities and conditions are the ones stated in the Claude marketplace listing for ICP MCP, titled Internet Computer.